A research informatics analyst is reviewing an AI-assisted workflow for her clinical team. She wants to read the instructions behind the statistics stage alone and needs to know which file to open.

In the clinical-trial-protocol-skill, part of Anthropic's anthropics/healthcare repository, each step is an independent subskill, a separate instruction file kept in the `references/` directory. There are six:

- `00-initialize-intervention.md`: collects device or drug information
- `01-research-protocols.md`: clinical trials research and FDA guidance
- `02-protocol-foundation.md`: protocol sections 1-6
- `03-protocol-intervention.md`: protocol sections 7-8
- `04-protocol-operations.md`: protocol sections 9-12
- `05-generate-document.md`: NIH protocol generation

The number at the start of each name matches the step. Sections 9-12 cover assessments, statistics and operations, so the analyst opens `references/04-protocol-operations.md`.